Staff at a city library want their admin screen to show more than a spinner while Claude writes reading-level summaries for the children's collection. They would like to see how many titles are still in progress and, at the end, how many worked and how many failed.

The job runs through Claude's Message Batches API, and the batch object reports these numbers itself. Retrieving the batch returns a `request_counts` field with counts such as `processing`, `succeeded` and `errored`. The TypeScript backend reads them directly:

```typescript
const batch = await client.messages.batches.retrieve(messageBatch.id);
console.log(`In progress: ${batch.request_counts.processing}`);
console.log(`Succeeded: ${batch.request_counts.succeeded}`);
console.log(`Errored: ${batch.request_counts.errored}`);
```

While the batch runs, `request_counts.processing` feeds the progress display. Once `batch.processing_status` is `"ended"`, `request_counts.succeeded` and `request_counts.errored` give the outcome line for the staff.